Work on a Claude Managed Agents memory store happens at three levels, and each level has its own command group in the `ant` CLI. Creating, retrieving, updating, listing, deleting or archiving a whole store belongs to `beta:memory-stores`. Single entries inside a store belong to `beta:memory-stores:memories`. The history of edits belongs to `beta:memory-stores:memory-versions`. Anthropic's Code with Claude 2026 workshop "Agents that remember" points participants to the `--help` flag on each group, as in `ant beta:memory-stores --help`, to see everything the CLI can do with memory stores.